# Review Comments: Login Plan for an Enterprise MCP Client

A developer submitted this plan for a Model Context Protocol (MCP) client meant to support the Enterprise-Managed Authorization extension:

```text
1. Redirect the browser to the enterprise identity provider.
2. After login, receive the authorization code and request a token.
3. Discard the ID Token once the session starts.
4. For each MCP server, show the employee an authorization prompt.
```

**Steps 1 and 2: correct.** The client redirects the browser to the enterprise identity provider (IdP), and the user logs in there. The IdP's authorization code travels back through the browser to the client, which sends it to the IdP in a token request and receives an ID Token.

**Step 3: change it.** The client must store the ID Token, because the rest of the flow depends on it.

**Step 4: replace it.** The extension defines a delegated flow with the IdP as intermediary between client and server. The client requests an Identity Assertion JWT Authorization Grant (ID-JAG) from the IdP, then exchanges the ID-JAG for an access token from the MCP server's Authorization Server. Per-server prompts do not belong here. Employees authenticate once through single sign-on (SSO), using the corporate credentials that also cover email, Slack and other work tools, and the IdP issues tokens for approved servers without asking again.

**Why step 4 matters.** Organizations pick this extension so that employees can use MCP tools with existing corporate SSO credentials and skip per-service authorization flows. It also suits organizations whose compliance requirements demand an auditable authorization trail for all MCP server access.

**Revised steps:**

```text
3. Store the ID Token.
4. Exchange the ID Token at the IdP for an ID-JAG.
5. Exchange the ID-JAG at the MCP Authorization Server for an access token.
```